The Claude Opus line splits into three groups by token limits. Opus 4.6, 4.7, 4.8, 5, 5.5 and 5.6 each offer a 1M-token context window and 128K tokens of max output. Claude Opus 4.5 has 200K of context and 64K of output. Claude Opus 4.1 and Opus 4, both retired except on certain cloud platforms, have 200K of context and 32K of output, at $15 input and $75 output per million tokens.